**Picking a Claude model for a responsive chat interface**

*Users notice every pause in our chat widget. Which current Claude model responds quickest, and does "Fast" promise a specific response time?*

Claude Haiku 5.5 has the top comparative latency rating, Fastest. Claude Sonnet 5.6 follows with Fast, while Claude Opus 5.6 and Claude Fable 5.2 are both rated Moderate.

None of these labels is a time guarantee. They rank the models relative to the current lineup and carry no figure in seconds. The latency your users see depends on prompt length, output length, and thinking effort, so two requests to Claude Sonnet 5.6 can take different amounts of time. Look at those three factors in your widget along with the choice of model.